"I never turned Auto mode on, so why didn't my command run?" Rashid, a financial analyst, put that question to IT after a shell command in the Claude tab of Claude Desktop was stopped. He works in Manual mode on a third-party (3P) deployment that uses Vertex AI.

Claude Desktop v19.39161.1, released 2026-12-17, changed Manual mode in the Claude tab: the model provider began checking shell commands, even with Auto mode off, and flagged commands didn't run. A flag from the provider would explain what Rashid saw, and leaving Auto mode off doesn't avoid the check.

The change applied on Vertex AI, Foundry, Claude Platform on AWS, Claude Models on Google Cloud (Anthropic managed), and Amazon Bedrock. Bedrock had an exception: Sonnet 4.5, Opus 4.1, and older models there were left out.